# Code review: upgrading the Claude Agent SDK for TypeScript from 0.3.219 to 0.3.238

**Comment 1, exit handling.**

```ts
case 'bypass_permissions_disabled':
```

Delete this branch. Version 0.3.234 removed `bypass_permissions_disabled` from the `ExitReason` type, so an explicit `case` for it now causes a compile error. The value was never emitted, and runtime behavior is unaffected.

**Comment 2, skill selection.**

```ts
skills: ['*']
```

Version 0.3.221 started rejecting wildcard-form names in the `skills` option with a clear error, along with malformed names that contain delimiters or control characters. To enable every skill, write this:

```ts
skills: 'all'
```

**Comment 3, authentication display.** Version 0.3.234 updated the `ApiKeySource` type to include the values that `system/init` actually reports. Make sure the display covers `ANTHROPIC_API_KEY`, `apiKeyHelper`, `/login managed key` and `none`.

**Comment 4, progress panel.** The panel depends on `TodoWrite`, and the application runs Claude Sonnet 5. Version 0.3.233 took `TodoWrite`, `TaskCreate`, `TaskGet`, `TaskUpdate` and `TaskList` out of the default tool surface on Opus 4.8, Sonnet 5, Fable 5, Mythos 5 and newer models. Name the tools in the `tools` option, reference them in `allowedTools`, or set `CLAUDE_CODE_ENABLE_TODO_TOOLS=1`.

**Comment 5, subagent MCP results.** Any parser that expects a bare value in `tool_use_result` needs a second look. Version 0.3.232 changed subagent MCP `tool_result` frames whose result carries `_meta` to emit `{ content, _meta }`, the shape that main-loop frames use.